**How earlier findings reach the code in the Feature Development Plugin**

The patterns found while exploring a codebase and the architecture that the user picked both feed into the code that gets written. Those inputs come from Phase 2 and Phase 4 of the `/feature-dev` workflow. The building step instructs Claude to read every relevant file that earlier phases flagged, keep strictly to the project's conventions, produce clean code with good documentation, and track progress continuously by updating todos. In Anthropic's Feature Development Plugin, that step is Phase 5, Implementation, and it starts only after the user's approval.